**Notices for held cross-session messages in Claude Code 2.1.328**

Cross-session messaging, in which one Claude Code session messages another, gained three notices in version 2.1.328 (November 19, 2026). A warning appeared when a message from a session that skips permission prompts may be held and dropped by a cloud session. VS Code showed a notice when a message from another session was held, linking to the settings file that can allow it. In `claude -p` text output, stderr reported a held or dropped message and how to allow it.